Hana, an operations admin, wants two weeks of feedback on how staff use Claude. She worries about three things: whether her blunt working title will be visible to employees, whether she must remember to shut the poll off during her vacation, and whether she can stop sooner if enough answers arrive.

Surveys in Claude, in beta for Enterprise plans, settle all three. The name she gives a survey is internal only, so a label like "Q3 renewal evidence" never reaches users. She sets a start date and an end date when creating it under Analytics > Surveys; the survey runs for that window and then closes automatically. To finish ahead of schedule, she opens the survey's results page and closes it early.

Organizations using customer-managed encryption keys (CMEK) can't use surveys during the beta.